**Why "idle" doesn't mean "stored": the end of a turn on self-hosted Claude Managed Agents**

Two things happen when an agent finishes a turn on a self-hosted Claude Managed Agents server, and they aren't synchronized. The session goes idle, and the server copies the turn's outputs, the files written under `/mnt/session/outputs`, out of the sandbox. Idleness can come first. Since deleting a session also deletes its outputs, a client that cleans up on idleness alone can lose files. The safe order is to wait for the sync, check for errors, and then list and download.

The signal for the first stage is the `session.files_synced` event, sent when copying completes. It is a preview feature, subject to change, and it needs the `self-hosted-files-2026-12-09` beta. The Python SDK has no type for it, so the code below compares a string. `client` is an `Anthropic()` client pointed at your server.

```python
import time

def wait_for_sync(client, session_id):
    betas = ["managed-agents-2026-04-01", "self-hosted-files-2026-12-09"]
    event_types: list = ["user.tool_result", "session.files_synced"]
    for _ in range(60):
        events = client.beta.sessions.events.list(
            session_id, types=event_types, order="desc", limit=1, betas=betas
        )
        if events.data and events.data[0].type == "session.files_synced":
            return True
        time.sleep(5)
    return False
```

The request asks for the newest event of those two types. Until the sync finishes it returns the last tool result, and afterward the sync event. Sixty checks at 5-second intervals give a limit of 5 minutes.

A `False` result is ambiguous. The turn may have changed no outputs, in which case the event never arrives, or the server may still be copying. Confirm that every expected file is in hand before deleting the session.